**It took us three setup tokens to get setup to pass. After the switch to the new CA, which ones need revoking?**

All three, apart from any that are already revoked. To finish moving a Claude Enterprise MCP tunnel onto a certificate authority (CA) that setup added, have an Owner revoke each setup token that you got for this install, under **Setup tokens** on the tunnel's page in claude.ai. On Helm, also delete any `tunnel-setup` Secret:

```bash
kubectl -n mcp-tunnel delete secret tunnel-setup --ignore-not-found
```

Use your install name in place of `mcp-tunnel` if it differs. Leave the `mcp-tunnel` Secret alone, since it holds the stored CA and server certificate. Docker Compose prompts for the setup token, so the Secret step is Helm only.